**Sending text as a document when a Bedrock session starts**

To hand an agent some written material in its first message, a Claude Managed Agents caller on Amazon Bedrock (beta API) can wrap the text as a document. At least one character of text is required, and "text/plain" is the only MIME type accepted for this form. The shape, called `BetaManagedAgentsPlainTextDocumentSource`, fills the `source` field of a `document` block inside an `initial_events` user message on `POST /anthropic/v1/sessions`. Background for the model can go in the block's optional `context` string, and a name in its optional `title`.

```json
{
  "initial_events": [
    {
      "type": "user.message",
      "content": [
        {"type": "text", "text": "Summarize these notes."},
        {
          "type": "document",
          "source": {"type": "text", "media_type": "text/plain", "data": "Meeting moved to Friday."}
        }
      ]
    }
  ]
}
```